**Q: No-auth MCP server. How strong do my state IDs need to be?**

Use at least 128 bits of cryptographically secure entropy, and give each ID a bounded lifetime. That is the recommendation in SEP-2567 (created 2026-03-11) for unauthenticated Model Context Protocol servers. A state handle is the identifier a creation tool returns, such as a `basket_id`, which later tool calls pass back. With no authentication there is no auth context to check it against, so the handle is necessarily a bearer token: whoever holds it can use the state. Like the rest of the SEP's server guidance on handles, this is non-normative. Authenticated servers are advised instead to validate `(handle, auth_context)` on every call.